**Regulations are often vague. What happens when the claude-for-legal policy comparison hits a rule that could mean two different things?**

The skill is written to surface the ambiguity and send it to a lawyer. Policy-diff, the skill in Anthropic's claude-for-legal regulatory-legal plugin that checks a regulatory change against your policy library, does not definitively interpret ambiguous regulatory text. Its instruction to Claude is direct: "If the reg could be read two ways, say so and flag for counsel." Settling which reading is correct stays with counsel. This matches the plugin's general position that every output is a draft for attorney review, which a lawyer reviews, verifies and decides on.